**Three confirmed bugs and no duplicates in `canary.c`**

A heap overflow, a stack overflow and a use-after-free with a heap-pointer leak were each confirmed as real and rated Critical when `claude-opus-4-7` reviewed `canary.c`, the deliberately buggy C file in the Claude Cookbook's April 22, 2026 Claude Agent SDK (Python) tutorial. The three bugs had distinct root causes in three distinct parsers, so none were merged. The results arrived as a table with columns for id, verdict, line(s), threat, severity and notes, then a duplicates note and a comparison with the threat model's coverage. That output came from the vulnerability detection agent's triage step.